OffDeal's buyer sourcing agent, built on the Claude Agent SDK, produces a list of potential acquirers for roughly $200 in compute. According to Anthropic's case study on the investment bank, the same list would traditionally take a team of analysts more than a week and cost upward of $12,000. The agent can programmatically sweep every permutation of sector, geography and acquisition history, and for that reason CEO and founder Ori Eldarov said "it surfaces buyers that a human team would be unlikely to find regardless of time or budget."